HTTP status 400 is what Claude Opus 5.6 can return for a Messages API request that runs without trouble on another Claude model. Replacing the model ID with `claude-opus-5-6` while leaving the rest of the request untouched is enough to trigger it. Rules that can cause the error include the data retention requirement, the `thinking` setting (omit it or use type `"adaptive"`), the `tool_choice` type (`auto` or `none`), sampling parameters and a prefilled final assistant turn.